# Support access for Claude and Claude Console accounts

Anthropic's support options depend on the plan and on the role a person holds in an organization. Help comes from the help documentation, from Fin, which is Anthropic's AI support bot, and, for some accounts, from the human Product Support team.

**Full access.** People on the Pro and Max plans, owners of Team and Enterprise plans, and Console Admins can use all three: every help article, Fin, and further assistance from Product Support specialists.

**Team members and Console non-Admins.** A Team plan member who is not an owner, or a member of a Console organization who is not an Admin, chats with Fin. Human specialists are not directly available for these seats. When Fin cannot resolve the problem, the account's Primary Owner, Owner or Console Admin contacts the human team on the member's behalf.

**Enterprise members.** Enterprise plans add a role called the support contact. Primary Owners and Owners designate these members, who can then reach human support without being Owners and are offered the choice to wait for a human during a Fin chat. Admins and Owners keep human support access by default. Everyone else in an Enterprise organization works with Fin and escalates through the Primary Owner, an Owner or a designated support contact.

**Free users.** Free Claude users get the help documentation and Fin, plus account deletion support in cases where self-serve deletion is unavailable.

The medium is the same at every level: support happens in writing, through the support messenger and email. Anthropic does not offer phone, video or live chat support. An Enterprise customer who needs a live working session can arrange one through their Anthropic account team.